**Q: Am I right that the Microsoft Dataverse plugin goes beyond reading and writing rows, and can also be asked to make tables or add people to teams?**

That's right. Among the example prompts in the Microsoft Dataverse plugin's listing in the Claude plugin marketplace, three go beyond working with records. A schema task appears as "Create a customer feedback table with name, rating, and comment columns". Solution work is shown by "Pull the schema and pack it into a solution". The administration example is "Add a teammate to the sales team on the dev environment". All three are written in plain English for a coding agent that is connected to Dataverse.